**`SESSION_STORE_REDIS_URL` and the live Redis tests**

`SESSION_STORE_REDIS_URL` tells the live tests of the reference Redis session-store adapter, `RedisSessionStore`, which Redis server to use. The adapter is one of the examples of the Claude Agent SDK for TypeScript. A run has three steps: start Redis from the `redis:7-alpine` image on port 6379, install dependencies in `examples/session-stores/redis`, and execute the `test:live` script with the variable set.

```bash
docker run -d -p 6379:6379 redis:7-alpine
cd examples/session-stores/redis
npm install
SESSION_STORE_REDIS_URL=redis://localhost:6379/0 npm run test:live
```